Twenty is the most project tag values that one Claude Platform usage or cost report request can filter by, counted across all keys, and a 21st value brings a `400` error. Within that cap, adding a value to a key widens the match because those values are joined by OR. Adding a different key narrows it because keys are joined by AND. This logic governs the `tags[claude_project]` filter entries of the Usage and Cost Analytics API, in beta under `analytics-usage-cost-2026-08-24`.